If you want your own layout for the times in Claude Code's turn duration message and transcript viewer, the `/config` menu won't help, since it offers presets only. Open a settings file instead and give the `timeFormat` key (v2.1.257 or later) a strftime pattern. The `%` character is what marks the string as a pattern; a string that has no `%` and matches no preset falls back to `"auto"`. For a two-digit 24-hour clock that reads `18:05`, write:

```json
{
  "timeFormat": "%H:%M"
}
```